**Fewer approval clicks for harmless lookups**

A technical writer uses a small agent, built by a colleague with the Claude Agent SDK, to search a large repository of manuals. She keeps approving requests that only open or search files and would like those to pass without asking.

Her colleague can add a `PreToolUse` hook, a callback that runs before each matching tool call. When the tool is one of the read-only tools Read, Glob or Grep, the callback returns `permissionDecision: 'allow'` inside `hookSpecificOutput`. In Python the core of it is:

```python
if input_data["tool_name"] in ["Read", "Glob", "Grep"]:
    return {
        "hookSpecificOutput": {
            "hookEventName": input_data["hook_event_name"],
            "permissionDecision": "allow",
        }
    }
return {}
```

An `allow` decision skips most permission prompts, not all of them, so she may still see some. For every other tool the callback returns `{}`, which makes no decision and leaves the call to the normal permission checks.